A Claude Code or Claude Desktop installation that works today in a Claude Enterprise organization can have its requests rejected later if nobody updates it. This happens in organizations with the HIPAA configuration, where Anthropic's servers turn away requests from any version below a required minimum and that minimum climbs over time. Ongoing updates to both Claude Code and Claude Desktop are how administrators keep developers at or above the HIPAA configuration's minimum version.